**`PKCE state missing or expired` and other pasted-code errors**

`PKCE state missing or expired` can appear in the Claude Science desktop app (closed; Claude Science is now in Claude) after you paste a sign-in code. Select **Back** and follow the sign-in steps again. A different message, saying the code wasn't recognized or was issued for an earlier sign-in attempt, has a shorter fix: select **Open on web** again, approve access, and paste the whole new code.